`team_chat:delete:member:admin` is the only granular OAuth scope listed for two account-level Zoom Team Chat endpoints: Remove a member, and Batch remove members from a user's channel. The other membership endpoints in that group offer two forms. List channel members shows `team_chat:read:list_members` and `team_chat:read:list_members:admin`, while Invite channel members shows `team_chat:write:members` and `team_chat:write:members:admin`. The mapping comes from `granular-scopes.md` in the Zoom plugin of Anthropic's `knowledge-work-plugins` repository.